`managed-agents-2026-04-01` stands alone in the list of required beta headers for outcomes in Claude Managed Agents. No separate outcomes-specific header is listed next to it. An outcome describes what a finished result should look like and how its quality is measured, and the agent self-evaluates and iterates until that target is met. The feature is in beta on every model, so the header requirement is the same whichever supported model the agent uses.